# The Conference Room Connector Reference in the Zoom Plugin

Anthropic's knowledge-work-plugins repository on GitHub holds a partner-built Zoom plugin, at `partner-built/zoom-plugin`, that helps Claude plan, build and debug Zoom integrations. Among its REST API reference files is `skills/rest-api/references/crc.md`, which covers the Zoom Conference Room Connector (CRC) API. The file calls itself the authoritative endpoint inventory for Conference Room Connector and says that it mirrors the official Zoom API Hub OpenAPI document for this product area.

Its contents are derived from that document. The canonical definition is the OpenAPI JSON published at https://developers.zoom.us/api-hub/crc/methods/endpoints.json, and the methods and paths in the reference are generated from the official API Hub `paths` object. The base URL that it gives for the API is `https://api.zoom.us/v2`.

The reference also sets out a division of labor inside the plugin. It is meant for endpoint discovery and inventory: finding out which operations exist and what their paths are. The neighboring `../examples/` folder is for orchestration patterns, and it is not to be used as the canonical source of path names.

The inventory is compact. It counts 20 endpoint operations, spread over 9 path templates and grouped under 5 tags:

| Tag | Operations |
|---|---|
| Account | 2 |
| Api Connector | 7 |
| Cisco/Polycom Rooms | 5 |
| Participant | 1 |
| Room Template | 5 |

Operations outnumber path templates because one path usually accepts several HTTP methods. Api Connector is the largest tag, with seven operations, and Participant is the smallest, with one.